Hannah, an IT analyst at a university, tries to match a report of Claude's settings against her spreadsheet of Slack workspaces. Nothing lines up: her sheet holds values like `T0123ABCD`, while the report shows identifiers with a different prefix.

The report comes from the `anthropic_beta_claude_tag_slack_workspaces` data source in the Anthropic Terraform provider (public beta), where `items.sources` names the settings level behind each setting. The `slack_workspace` level under `items.sources.environment_id`, `items.sources.guest_policy` and `items.sources.instructions` has one read-only string field, `slack_workspace_id`. That value is the workspace's identifier starting with `slws_`, not Slack's own identifier starting with `T`.

Each item carries both kinds, so Hannah can translate between them. `items.id` starts with `slws_`, and `items.slack.workspace_id` starts with `T`. One naming overlap deserves care: the data source's optional top-level argument, also called `slack_workspace_id`, takes Slack's identifier rather than the `slws_` one.